# Intake Questions and Local Rules in a Legal-Clinic Guide

The legal-clinic plugin in Anthropic's `anthropics/claude-for-legal` GitHub repository serves law school clinics, where students supervised by clinical professors give free legal help. Its `/legal-clinic:build-guide` skill interviews the supervising attorney and writes a practice-area guide, a markdown file that student-facing skills read before producing output. Two steps of that interview collect knowledge specific to a practice area: the intake step and the local rules step.

In the intake step, the skill instructs Claude to show the supervisor the generic intake defaults for the practice area. These are the same defaults that the plugin's `client-intake` skill uses, and they exist for four areas:

| Practice area | Default topics |
|---|---|
| Immigration | status, entry, prior applications, country conditions, family, criminal history, timeline urgency |
| Housing | housing type, what happened, lease, habitability, timeline |
| Family | relationship, issue, children, safety, orders, hearings |
| Consumer | debt type, contacts, documentation, filings, deadlines |

For any practice area outside those four, Claude is told to ask the supervisor to describe the intake from scratch. The step records questions to add, remove or rephrase, a list of red flags, and good-fit criteria, meaning what separates a case the clinic takes from one it refers out.

The local rules step has a narrower scope. The state and primary court were already set at cold-start, the plugin's initial setup interview, and appear under `## Jurisdiction` in the plugin's `CLAUDE.md`. The step therefore offers to capture a short list of pointers to local rules and forms for the practice area, which student-facing skills should use when drafting or advising. One of the skill's examples is "USCIS filing address for the local field office."